**Worked example: a launch check for an Enterprise Frontier Safeguards offering**

An Organization Admin at a software company has just created a workspace with Enterprise Frontier Safeguards (EFS) on, to carry customer traffic on Claude Platform. The company holds its own bucket. Engineers want to begin sending requests, so the admin runs through a series of checks.

First she opens the Workspaces page in the Claude Console and views the workspace's side panel. **Case review by** shows **My organization (approved user profiles only)**. That passes, and **My organization** would have passed too.

An engineer asks to fire off test requests. She says not yet: tests wait until Anthropic approves the company's first user profile. The company plans to get that approval by onboarding its first customer. Using one user profile for the whole application is the other route.

Real traffic has its own gate. She must confirm that the bucket change has taken effect, because until it has, Sealed Safety Data might land in Anthropic-managed storage.

Next she reads the customer list and finds one customer that isn't eligible for EFS. Before serving it, she creates a second workspace with EFS off and Human Review (an Anthropic team's review of safety monitoring findings) on. For models that require 30-day data retention there, she selects the **Anthropic managed** card, meaning storage that Anthropic runs.

She also adds a standing rule to the runbook: no protected health information goes to the EFS workspace, including any sent for customers. EFS is not HIPAA-eligible and falls outside a Business Associate Agreement.